Intuit Accountant Suite is a Claude plugin for accountants. It is separate from the Intuit QuickBooks plugin, although both appear in the same Claude changelog entry of December 7, 2026. That entry describes Intuit Accountant Suite as in beta in the US and says accountants can add it from Plugins.